Ten tasks and two or three reps is the starting size recommended for eval runs in Anthropic's single agent loop kit. Each task, each rep (repeat run) and each version of the system means calls to the user's model, which is why the kit's single-agent-loop skill requests permission ahead of every paid run and supplies a token estimate drawn from runs it has already measured. The audit step is different: it reads code, and its cost is that of a Claude Code session.